Getting from an outline to a finished export in PowerPoint, Google Slides or another tool of the user's choosing is the subject of a live workflow in an Anthropic webinar. This brief-to-export segment sits alongside two other topics: when to use Claude Design and how to import a company's design system. All three belong to the on-demand session "Getting Started with Claude Design".